`clear_at` marks a turn-scoped reminder on the Claude API, meant for text that should not persist in the conversation. It is one of the append-only forms that add instructions without disturbing the prompt cache's prefix. Its companion for instructions given partway through a session is the mid-conversation system message, a `role: "system"` message inside `messages`, which takes the place of editing the top-level `system`. Both forms depend on the model, so availability needs confirming for the model in use.